The "Prompt evaluation" module belongs to the Claude Academy course "Claude with Google Cloud's Vertex AI", where it comes second. It presents a typical eval workflow (eval is short for evaluation), followed by lessons on generating test datasets and running the eval. Two grading approaches each get a lesson: model-based grading and code-based grading. The module finishes with a quiz on prompt evaluation.